A Claude Cowork plugin is a single installable package built around a specific job. It bundles three kinds of component: skills (step-by-step playbooks that Claude loads when a task matches), subagents (purpose-built assistants for specific kinds of work), and connectors (MCP integrations with apps). A plugin can include any combination of the three, so not every plugin contains all of them.